**My Terraform output from `anthropic_beta_effective_spend_limits` shows `period_to_date_spend` as `"12050.5"`. I'm guessing that's cents, with a fraction because usage isn't rounded. Am I reading it right?**

Yes, if your organization bills in USD. In the Anthropic Terraform provider, `items.period_to_date_spend` is the member's spend so far in the current period, given as a non-negative decimal string in the minor unit of `currency`, which is cents for USD. It may carry fractional minor units up to three decimal places because metered usage is not rounded to whole cents.

Treat `"0"` with care. The field reads as `"0"` when the spend reading is temporarily unavailable, so a zero does not always mean the member has spent nothing.